The inventory-planner skill in Anthropic's small-business plugin owns the approved purchase order (PO) document and keeps it. When QuickBooks or NetSuite is connected, it passes the `ap-processor` skill a coded memo for each PO containing the vendor, PO number, total, expected date, and the account, class and job. The memo lets the bill three-way-match against a real record when it arrives. The `ap-processor` skill reads POs and does not create them.